Users of a coaching app sometimes fail to enter their video session, and the developer on call has no log that says why. The Zoom plugin's guide to the Zoom Video SDK for Web gives an error handling pattern: wrap the awaited join in try/catch and switch on `error.type`.

```javascript
try {
  await client.join(topic, signature, userName, password);
} catch (error) {
  switch (error.type) {
    case 'INVALID_PARAMETERS':
      console.error('Invalid join parameters:', error.reason);
      break;
    case 'INVALID_OPERATION':
      console.error('Duplicate operation:', error.reason);
      break;
    case 'INTERNAL_ERROR':
      console.error('Service unavailable:', error.reason);
      break;
    default:
      console.error('Join failed:', error);
  }
}
```

For the three known types, the pattern logs a short label together with `error.reason`. The default case logs the whole error object, so a failure of any other type still leaves a record. With this in place, the developer can tell one kind of failed join from another.